Gareth, a DevOps contractor for a furniture maker, registered the client's cloud bucket with its Claude organization yesterday, and the entry still shows `pending_configuration`. He needs it ready for use. He also considers repeating the same step weekly as a health check.

The Claude API's beta Organization endpoints call the bucket External Storage, and the step he needs is Activate External Storage:

```
POST /v1/organizations/external_storage/{external_storage_id}/activate
```

On pending storage, this call verifies it and makes it available, which solves Gareth's first problem.

The weekly idea does not work. When storage is already available, active or draining, the endpoint returns it unchanged and performs no check at all. A repeated activation would come back without having tested the bucket, so Gareth uses the call for the pending entry and drops it from his weekly schedule.